**Picked the wrong key for a workspace: is there an undo?**

*We have two KMS keys with similar names, and I'm nervous about choosing the wrong one. If I do, I can just change it in settings afterward, right?*

You can't. On Claude Platform on AWS, attaching a customer-managed encryption key (CMEK), meaning your own AWS KMS key, to a workspace is permanent. The key can't be removed from that workspace, and it can't be replaced with another key. Confirm which key you selected before you click **Confirm**.

The similar names carry a second risk. If someone later deletes the attached key, mistaking it for the spare, Anthropic can't recover the data that key protects.